`/.well-known/oauth-authorization-server` is the authorization server document to edit when publishing split metadata, the method that lists one hostname for browsers and a tunnel hostname for Claude in OAuth through a Claude Enterprise MCP tunnel. A server that publishes only `/.well-known/openid-configuration` gets the edit there instead. When the new `issuer` includes a path, such as `/realms/example`, the document is `/.well-known/oauth-authorization-server/realms/example`.